A tabletop game designer named Owen tried to make his dice tool visual by stuffing HTML into the text that the tool returns. He wants Claude to show real dice faces, and he suspects that markup in a text result is the wrong place for a page.

An MCP App, interactive UI that an MCP server renders inside a Claude conversation, has a defined shape on the server. It has two parts. The first is a resource whose URI uses the `ui://` scheme, such as `ui://quickstart/dice`, and whose content is the HTML to render. The second is a `_meta.ui.resourceUri` field on the tool that points at that resource.

```js
const DICE_UI = 'ui://quickstart/dice';

// in the tool's config
_meta: { ui: { resourceUri: DICE_UI } },
```

Owen moves his HTML into the resource, which he registers with `registerAppResource` from the JavaScript MCP Apps SDK, `@modelcontextprotocol/ext-apps`.